The ChatAndBuild case study, published by Anthropic about a no-code AI app platform that uses Claude, argued that non-English speakers have a built-in economic advantage. ChatAndBuild had reported that dense languages like Japanese express requirements in fewer tokens than English. Better token utilization, the study said, means longer conversation histories, more complex context and richer agent training, all for the same cost.